Sofia's monitoring client generates a random identifier for each callback registration, hoping to avoid duplicates when it restarts and registers again. She can't find a field to send it in.

No such field exists. In the MCP Events Extension (SEP-3415, 2026-10-05), a webhook subscription has no client-generated `id`. It is identified by its subscription key, `(principal, delivery.url, name, arguments)`: who asked, where it delivers and what it listens for. `principal` is the server's canonical identifier for the authenticated subject, such as an OAuth `sub`, an API key ID or a service-account name. `arguments` is compared by canonical-JSON equality.

The server uses the key for idempotent upsert on `events/subscribe`, for lookup on `events/unsubscribe`, and for isolating tenants. When Sofia's client resubscribes with the same four values, it addresses the same subscription.